An Azure subscription is one of the things that an organization can set up as a linked cloud account, which is an account it has proved it administers so that its Anthropic programs can apply there. One group should not link the subscription themselves: organizations whose own customers use Claude through the organization's product on Claude in Microsoft Foundry. For them, the Anthropic account team does the linking, and what the team links is the Foundry organization.